# Sequence: from Policy Redraft Memo to a closed gap

The `/regulatory-legal:policy-redraft` skill in Anthropic's claude-for-legal repository ends with a memo, and the remaining steps belong to people. A gap here is a difference between a policy and a regulation, which the plugin records in its gap tracker.

**Stage 1: the memo arrives.** It opens with a work-product header and a reviewer note. It names the gap, the regulation and the policy, and carries the status "PROPOSAL — not yet reviewed or approved". The Bottom line spends one sentence each on the gap, on what the redraft does and on what needs review. The marked-up sections come next, then a change summary table headed #, Provision, Current, Proposed, Why and Verify, then a before-applying checklist and next-step options.

**Stage 2: the user picks a direction.** The memo offers five:

1. Apply and get sign-off.
2. Get more information on a specific change, such as a cite verified or a threshold checked.
3. Escalate to the owner or GC (general counsel) if the redraft raises something above the policy owner's authority.
4. Watch and wait, with a revisit note added to the gap tracker, if the rule's status is uncertain or the policy owner is unavailable.
5. Something else.

**Stage 3: the checklist is worked through before applying.** Someone confirms that the redraft was made against the current approved version of the policy. The rule status and effective date are verified at the Federal Register docket or with outside counsel. The policy owner reviews the change, and it goes through the organization's policy-change approval process.

**Stage 4: the tracker is updated.** The checklist's final item places this step after the change has been both applied and approved, and not before.